`break` appears twice in a PHP stream loop for Claude Managed Agents (SDK beta namespace), under two conditions of different shape. The idle condition has two parts: the type is `session.status_idle` and the stop reason is anything other than `requires_action`, which would mean the session is waiting on the client. The termination condition has one part, the type `session.status_terminated`, with no stop reason consulted.

```php
foreach ($stream as $event) {
    // handle the event
    if ($event->type === 'session.status_idle' && $event->stopReason->type !== 'requires_action') {
        break;
    }
    if ($event->type === 'session.status_terminated') {
        break;
    }
}
$stream->close();
```